The stack trace from a real-estate listing summarizer is puzzling. It shows `AnthropicInvalidDataException`, but it points at a formatting method far away from the line that called Claude, and that call had finished without complaint.

This is the default behavior of the Anthropic Java SDK. When the Claude API returns a response that doesn't match the expected type, the SDK doesn't throw as the response comes in. It raises `AnthropicInvalidDataException` only when code directly accesses the mismatched property, so the failure surfaces wherever that property is first read. Code that never touches the property sees no exception.

A developer who prefers the check at the call site can ask for it by calling `validate()`, which confirms upfront that the response is completely well-typed:

```java
import com.anthropic.models.messages.Message;

Message message = client.messages().create(params).validate();
```